**Prompt hook rejections that never end the turn**

Some Claude Code hook events keep the turn going after a prompt hook's model answers `ok: false`, whether `continueOnBlock` is `true` or `false`. What differs is how the reason reaches Claude. It arrives as a tool error on `TaskCreated` and `PostToolUseFailure`. It arrives as the tool result on `TaskCompleted`, but only in the case where that event comes from a `TaskUpdate` call; `TaskCompleted` at the end of a teammate's turn follows different rules.